Hundreds of organizations, of all sizes, tried Anthropic's vulnerability scanning and patching product while it was still in a limited research preview. According to Anthropic, what they reported back influenced the version that later reached Claude Enterprise customers as a public beta. The product's earlier name was Claude Code Security, and it is now called Claude Security.